# How to Set Up a Local Copy of Claude Cookbooks

Claude Cookbooks, the GitHub repository anthropics/claude-cookbooks, is a collection of Jupyter notebooks and Python examples for building with the Claude API. The Quick Start in its CLAUDE.md file prepares a working copy in three steps. The first two use `uv`, the tool through which the repository installs dependencies and runs commands.

**1. Install the dependencies.**

```bash
uv sync --all-extras
```

**2. Install the pre-commit hooks.**

```bash
uv run pre-commit install
```

**3. Create the environment file and add an API key.** Copy the example file, then open `.env` and add your `ANTHROPIC_API_KEY`.

```bash
cp .env.example .env
```

After setup, the key rules in CLAUDE.md govern how the key and the dependency list are handled. The `.env` file is never committed. Code loads it with `dotenv.load_dotenv()` and then reads the key through `os.environ` or `os.getenv()`:

```python
import os
import dotenv

dotenv.load_dotenv()
api_key = os.getenv("ANTHROPIC_API_KEY")
```

When a notebook needs a package that is not yet in the project, add it with `uv`. CLAUDE.md says never to edit pyproject.toml directly, and it gives two forms of the command:

```bash
uv add <package>
uv add --dev <package>
```